**Quick one: how do I find out whether a particular Google Cloud region has the Claude model I want?**

There are two places to look. You can open Google Cloud's Model Garden (https://cloud.google.com/model-garden) and search for "Claude", or you can read Google Cloud's page titled "Anthropic Claude models on Agent Platform".

The check matters because Claude Models on Google Cloud (Google managed), the Claude offering that Google operates inside Agent Platform, doesn't carry the same lineup everywhere. Different regions offer different Claude models, so a valid model ID doesn't tell you that a given region serves it. One limit is known up front: regional endpoints, which send requests to a single named region such as `"us-east5"`, serve only Claude Sonnet 4.6 and earlier models.